**Q: I assumed an LLM judge would fail my RAG answers unless they closely matched the reference wording. My pipeline tends to be wordy. Is that how the Claude Cookbook's RAG eval behaved?**

No. In the recorded run of the Claude Cookbook's Retrieval Augmented Generation (RAG) guide, dated July 2, 2024, the judge was Claude 3.5 Sonnet, and it graded on substance rather than wording. The pipeline's output (the Generated Answer) passed when it conveyed the same key information as the reference (the Correct Answer).

Different phrasing did not cost a pass, and neither did extra detail that didn't contradict the reference. For example, an answer about temperature elaborated on what higher and lower values do. Claude 3.5 Sonnet still marked it correct, because the core idea matched, no critical information was missing and nothing conflicted.